With the repository cloned and both vendor keys in hand, a data analyst who rarely touches web apps asks what to type next. Anthropic's road trip planner quickstart for Claude Managed Agents offers a guided route and a manual one. The guided route is:

```bash
cd managed-agents/roadtrip-planner
npm install
claude "walk me through setting this up"
```

The last command reads `skill.md` and drives the rest. Someone who prefers the manual route replaces it with these steps:

```bash
ant auth login            # or put ANTHROPIC_API_KEY in .env
cp .env.example .env      # fill in NATIONAL_PARK_SERVICE_API_KEY and WINDY_API_KEY
./agents/setup.sh
npm run dev               # http://localhost:3000
```

`setup.sh` uses `ant apply` to create the environment, the vault and two agents, then adds the two credentials. The chat is then served at http://localhost:3000.